**Q: I'm new to Zoom apps and working through the Zoom plugin in Anthropic's knowledge-work-plugins repo. I assume I need both a client ID and a client secret, and that I copy them from the same place in Zoom Marketplace. Is that right?**

Yes, on both counts. The OAuth environment variables reference in the partner-built Zoom plugin for Claude marks `ZOOM_CLIENT_ID` and `ZOOM_CLIENT_SECRET` as required `.env` keys. `ZOOM_CLIENT_ID` holds the OAuth client identity, and `ZOOM_CLIENT_SECRET` holds the OAuth client secret. For each one the reference gives the same location: Zoom Marketplace -> OAuth app -> App Credentials. They are the only two of the plugin's four standard keys whose requirement is a plain "Yes", since `ZOOM_REDIRECT_URI` and `ZOOM_ACCOUNT_ID` are each tied to a particular type of OAuth.